**Questions and answers: Enterprise Frontier Safeguards (EFS) for AWS customers**

*What problem does EFS address?*
Many customers in regulated industries, financial services and healthcare among them, need to prevent misuse of AI. They also want to keep control over where their data is stored and who has access to it. EFS is meant to serve both needs.

*What does it provide?*
In Anthropic's words, EFS provides "state-of-the-art detection of sophisticated misuse while remaining compatible with zero data retention (ZDR)."

*Who helped develop it?*
More than 100 customers took part, along with cloud partners including AWS.

*Where is the monitored data kept?*
It is stored directly on infrastructure controlled by the customer, and automated safety monitoring analyzes it.

*Who runs EFS on Amazon Bedrock?*
AWS operates the safeguards on Amazon Bedrock. The customer connects its own Amazon S3 bucket, and from that point prompts and responses stay within the AWS boundary, in storage that the customer controls.

*Who receives the findings?*
On Amazon Bedrock, findings go to the customer's own team.

*Does either company keep the data?*
No. With EFS on Amazon Bedrock, neither Anthropic nor AWS retains the customer's data.

*What was its availability?*
When Anthropic made its AWS re:Invent announcement, EFS was in public beta for eligible customers. Anthropic said it will also be available in AWS AI Factories.

*What did it leave out?*
As of that announcement, EFS did not cover Claude Managed Agents sessions.